For a short summary of what Zoom's Meeting SDK documentation and API reference for Unreal contain, the Zoom plugin for Claude bundles a dedicated reference file. It links both Zoom sources, records how many pages were crawled, describes the API reference, and lists signals of drift. That file is titled "Unreal Reference Map" and belongs to the `meeting-sdk/unreal` skill of `partner-built/zoom-plugin` in the GitHub repository anthropics/knowledge-work-plugins.